"I set everyone to Claude Sonnet 4.6, so why does Marco keep opening new chats on Claude Opus 4.7?" asks an owner of an architecture firm's Claude Enterprise organization.

An organization default model is a starting point and does not lock anyone in. Members can select another model for any conversation, and by default Claude remembers each person's last selection. Marco's chats began on Sonnet 4.6 after the default was set. He then switched one conversation to Opus 4.7, so his following conversations start on Opus 4.7. That continues until the owner updates the default again in Organization settings > Models, at which point the new default replaces his selection. An owner who wants each new chat back on Sonnet 4.6 can turn on Always start with the default model and effort level.